**Worked example: checking standards references with web search in the Messages API**

Meridian, a fictional engineering consultancy, has a proposal that cites four Canadian engineering standards by clause. Meridian carries professional liability if a reference is wrong, so it wants each one checked against official sources before the proposal goes out.

**Step 1: add the tool.** The request's `tools` list gets a single entry. Its `name` is `web_search`, which never changes. Its `type` selects the tool version; Meridian uses `web_search_20260209`. Current versions are listed in the tool reference, which is the place to copy the value from.

**Step 2: restrict the sites.** An unrestricted search could return forum posts or reseller pages, which Meridian can't stand behind. The `allowed_domains` field limits results to named sites. It takes a list of bare domains, without `https://`, and each domain's subdomains are included.

```json
{
  "type": "web_search_20260209",
  "name": "web_search",
  "allowed_domains": ["csagroup.org", "cwbgroup.org", "ontario.ca", "canada.ca"]
}
```

The first two sites belong to bodies that publish these standards and certify to them. The other two belong to governments.

**Step 3: read the response.** The answer may be split over several text blocks with searches between them, so the program joins all the text blocks. Every search also adds a `web_search_tool_result` block holding the list of results, each with a `title` and a `url`.

**Outcome.** In the Claude Academy demo recorded in September 2026, Claude Sonnet 5 (`claude-sonnet-5`) found that two references checked out, a third checked out except for its subclause number, and the fourth was wrong. Results may differ on newer models.